**Package names and the cost field in the Claude Code SDKs**

Developers who wanted a Claude Code SDK in their own language received two of them on June 16, 2025, in version 1.0.23. For Python, the getting-started step was `pip install claude-code-sdk`. For TypeScript, the package to import was `@anthropic-ai/claude-code`. The SDK's total cost field had changed four days before: version 1.0.22, dated June 12, 2025, replaced the name `total_cost`, and the new name was `total_cost_usd`.